**Q: I just came across the Prior Authorization Review Skill in Anthropic's healthcare repo. What does it actually do?**

The skill, named `prior-auth-review-skill`, lives in `plugins/healthcare/skills/prior-auth` in the GitHub repository anthropics/healthcare. It automates the payer's side of reviewing prior authorization (PA) requests, which healthcare providers send to a health insurer. The skill processes the clinical documentation, validates medical necessity against coverage policies, and generates an authorization decision with supporting rationale.

Those decisions are not final. The skill's README says that it produces draft recommendations only, that appropriate professionals must review and confirm them, and that the payer organization "remains fully responsible for all final authorization decisions."